**Questions and answers: Joel Hron on AI returns and engineering work at Thomson Reuters**

These answers draw on what Thomson Reuters CTO Joel Hron said in an Anthropic article dated July 8, 2026.

**How does Hron think about return on investment from AI?**
His view is contrarian. "If you try to optimize too much for the rate of return calculation, you miss the forest for the trees," he said. He wants teams to feel the cultural and mindset shift first and to tune for cost per task afterward.

**Has he stopped measuring?**
No. Hron still follows traditional engineering measures, including DevOps Research and Assessment (DORA) measures and the time from idea to production.

**Is there a concrete result?**
Hron points to an error-remediation tool that Thomson Reuters built on Claude for internal use. By his account, it took a production issue that meant three hours of root cause analysis and turned it into a four-minute fix.

**What has changed for engineers?**
"The act of writing lines of code is no longer the job," Hron said of his engineers. The skills he ranks highest now are systems thinking, judgment and taste.

**Does the change stop at engineering?**
Hron sees it spreading further. He says AI makes people "more T-shaped," meaning able to reach across product, design and finance instead of staying in one lane.

**Which Claude tools do employees use?**
Claude Code helps employees get up to speed on code bases and build long-running agents. Claude Cowork is used by product, operations and business teams, who apply it to process automation and light prototyping.